**I'm new to a big codebase and want Claude Code to look into three unrelated areas. Does it have to go through them one at a time?**

Not when the investigations are independent. Claude Code can spawn several subagents that work simultaneously, each exploring its own area, and Claude then synthesizes what they found. For example:

```text
Research the authentication, database, and API modules in parallel using separate subagents
```

Parallel research has two costs. Each subagent's results return to your main conversation when it completes, so many subagents sending back detailed results can use up significant context there. Every subagent also spends tokens of its own while it runs.